A mobile team lead, Tomasz, has named a few shared values under `locals` in his Claude Approvals policy file, `.claude/approvals.yml`. He is unsure where a name may stand in for a value and whether it needs quotation marks.

Claude Approvals accepts `"@name"` as the whole value of `paths`, a people list, `seats`, `verdict`, or `override`. It also accepts `"@name"` as a single list item of `paths`, a people list, or `seats`. Inside a condition, the name carries no quotes of its own, as in `"pr/files_changed > @many"`.

```yaml
version: 1
locals:
  app_paths: ["ios/**", "android/**"]
  many: 30
rules:
  - purpose: "App changes take one person, or two when the change is large."
    paths: "@app_paths"
    verdict: { claude: comments, seats: 1 }
    override:
      - { if: "pr/files_changed > @many", verdict: { claude: comments, seats: 2 } }
```

In Tomasz's rule, `app_paths` is a whole value and `many` sits inside a condition.